Before choosing a model for an agent that must answer messages while its tools run, check the platform. On the Claude API and Claude Models on Google Cloud (Anthropic managed), the options are Claude Haiku 5.5; Claude Sonnet 5, 5.5 and 5.6; Claude Opus 4.8, 5, 5.5 and 5.6; Claude Fable 5, 5.1 and 5.2; and Claude Mythos 5, 5.1 and 5.2. Claude Platform on AWS lists the same models apart from the three Mythos versions. These are the models on which async tools in Claude Managed Agents are in beta.